**`csv.DictWriter` for Usage & Cost Admin API exports**

`csv.DictWriter` is the Python class that the Claude Cookbook uses to export data from Anthropic's Usage & Cost Admin API for external analysis. Beforehand, every result of every time bucket on all pages is flattened into `rows`, a list of dicts. The keys of the first row become the field names. The file is written only when `rows` is non-empty; otherwise the code suggests a longer date range or checking for recent API usage. `output_file` is the target path.

```python
import csv

if rows:
    with open(output_file, "w", newline="") as csvfile:
        writer = csv.DictWriter(csvfile, fieldnames=rows[0].keys())
        writer.writeheader()
        writer.writerows(rows)
else:
    print("💡 Try increasing days_back or check if you have recent API usage")
```